A contractor is finishing an engagement and handing back a borrowed laptop. Before he does, he signs out of Claude Code, Anthropic's terminal coding tool. The office network is flaky, and he wants to know whether his login was actually revoked on the server.

Claude Code 2.1.326 improved both ways of signing out in the terminal. Inside a session he can type:

```
/logout
```

From the shell he can run:

```bash
claude auth logout
```

As of 2.1.326, either one retries revoking the login. If the server doesn't confirm the revocation, Claude Code says where to revoke it. So the contractor should read what the command prints before closing the terminal. If it reports no confirmation from the server, he goes to the place it names and revokes the login there.